**Typo in my database host, so the initial install of the self-hosted Claude Managed Agents server chart didn't succeed. What's the right order for a retry?**

Uninstall first, then install. When a first `helm install` fails, run `helm uninstall` for that release before you install again. For the server, the release is named `cma-server` and lives in the Kubernetes namespace `cma-server`, so that's the one to remove.

After it's gone, correct the host in `database.url` in `cma-server-values.yaml` and repeat the install from the release archive's top directory:

```bash
helm install cma-server kubernetes/server/chart --namespace cma-server -f cma-server-values.yaml --wait
```

The rule is per release: uninstall the one whose first install failed.